**Moving audit findings out of the chat and into a tracker**

Brand violations can end up as tasks in the team's tracker, where each one names the file, the rule it broke and the fix. After auditing a folder of assets in Claude Cowork, ask Claude to file every high-confidence violation this way, for example assigned to the asset owner. The step requires a connected tracker, and Claude can create these tasks in Asana or Linear once either is connected.